Ingrid's expense bot turns away any message without a dollar figure and checks the final answer before showing it. On the OpenAI Agents SDK these checks are `@input_guardrail` and `@output_guardrail`, and she is looking for where to register them after moving to Claude.

With plain functions, the Claude Agent SDK for Python needs no registration. The checks stay in application code and are called in her run function:

```python
import re

def has_dollar_amount(user_input: str) -> bool:
    return bool(re.search(r"\$\d+", user_input))
```

She calls the input check before the loop and returns early when it fails. After the loop, she applies the output check to `ResultMessage.result`, the agent's final answer, and overrides it if needed.

The alternative for input is a `UserPromptSubmit` hook, which fires before the prompt reaches Claude and can block it. When it blocks, `ResultMessage.result` comes back empty and the caller doesn't see the reason.